`.asResponse()` differs from `.withResponse()` in what happens to the response body. Both belong to the Anthropic TypeScript SDK and give access to the raw `fetch()` `Response`. The first resolves when the headers of a successful response come in and never reads the body, which leaves room for your own parsing or streaming logic. The second reads and parses the body first, then resolves with the parsed `data` next to the `Response`. One exception applies to `.withResponse()`: for a request with `stream: true` or for a file download, `data` holds the stream or `Response` in an unread state.